Migrating to Claude Opus 4.8 was Anthropic's recommendation in a deprecation notice dated June 5, 2026. The notice gave developers two months: retirement on the Claude API was scheduled for August 5, 2026. The model being deprecated was Claude Opus 4.1, which appears in requests under the ID `claude-opus-4-1-20250805`.